# Design note: identity data and keys in an Enterprise Admin Console deployment of Claude Desktop

Anthropic stores the data that describes a Claude organization and its members, but treats credentials differently depending on what they unlock.

## People and organization settings

User accounts (name and work email), group membership, and administrator roles are stored by Anthropic. So is each request to join and each invitation, with the invited person's email address and role. **Organization settings** are stored too: name and logo, allowed email domains, how people can join, the IP allowlist, session length, the help contact's name and email address, and single sign-on and SCIM connections.

## Changes to membership

The organization's audit logs record events such as Claude sign-ins and sign-outs, invitations, role changes, and group changes. Anthropic keeps them regardless of the state of the **Compliance API** switch. An event can name the people involved and their email addresses, plus the IP address, device ID, and user agent of the person who acted.

## Two kinds of key

An API key for the Claude organization is created under **Organization settings > API**. Anthropic retains a hash of it, not the key itself. Stored beside the hash are the key's name, its scopes, a hint built from its first and last few characters, and who created, disabled, or deleted it and when.

A credential for the inference provider (the service answering model requests) or for an MCP server isn't stored by Anthropic. API keys, bearer tokens, and secrets of this kind should stay on users' devices, and the console rejects any that it recognizes. The exception is the client secret of a Google Desktop-app OAuth client, which Google doesn't treat as confidential. An administrator can enter one for Google sign-in to the provider or for a managed MCP server that signs in with Google.